Reviewing a briefing template for her insurance brokerage's sales team, Hana asks why the top of the page has no valuation figures and why some fields vanish for private prospects.

In the Sales / Business Development tear sheet of the partner-built S&P Global plugin (anthropics/financial-services on GitHub), the Company Header is one horizontal band meant for identification. It shows the company name in large, bold type, HQ, industry or sector, employees, latest annual revenue rounded to the nearest $B or $M, fiscal-year revenue guidance if earnings data provides it, and one headline metric such as adjusted EPS (earnings per share) or EBITDA margin.

Ticker and exchange, market cap, and FY EPS or EPS guidance appear only for public companies. Enterprise value and beta are left out because, according to the skill's reference file, a sales audience doesn't need them.